The pricing-promotions skill in Anthropic's anthropics/commerce-agents repository names three guardrails for the merchant agent: the per-change item cap, the movement caps, and protected fields such as a regulated fee. One movement cap, `max_price_delta_pct`, bounds permanent price moves. Because promotions end, the skill treats a date-bound promotion as the alternative to a permanent move over that cap. Claude is told to offer it for the operator to choose rather than stage it unasked in the move's place.